**Q: Deploying Launch Radar. We only use Linear. I can leave the Jira and Asana variables unset, correct?**

Correct. For Launch Radar, the Managed Agent template in anthropics/claude-for-legal, you set the MCP URLs only for the trackers that you actually use. The orchestrator and `tracker-reader`, the worker that reads tickets, skip MCPs that aren't configured. The full deployment exports the API key and the MCP URLs, then runs the deploy script:

```bash
export ANTHROPIC_API_KEY=sk-ant-...
export LINEAR_MCP_URL=... ATLASSIAN_MCP_URL=... ASANA_MCP_URL=... GDRIVE_MCP_URL=...
../../scripts/deploy-managed-agent.sh launch-radar
```

With Linear as your only tracker, you can omit `ATLASSIAN_MCP_URL`, which serves Jira, and `ASANA_MCP_URL`. The fourth variable, `GDRIVE_MCP_URL`, is for the Drive connector rather than a tracker.